Priya teaches high school economics and codes on weekends. She found a chat demo that draws loan payoff charts and would rather be guided through installing it than work from a manual alone.

The demo is the finance assistant quickstart, Claude Managed Agents × CopilotKit, at `managed-agents/copilot-kit-ag-ui` in the anthropics/claude-quickstarts repository. From that directory she can run:

```sh
claude "walk me through setting up this demo"
```

Claude Code reads the project's `CLAUDE.md`, the file that serves as the technical map of the app. For a user who asks to be walked through setup, that file gives three instructions: go step by step, run the commands for the user where possible, and check each result before moving on. The walkthrough covers prerequisites, provisioning and the first conversation.